Use case triage in the `ai-governance-legal` plugin, from Anthropic's claude-for-legal repository, classifies an AI use case against the team's registry as approved, conditional or never. The plugin's README warns that triage "is only as good as the registry." It therefore tells users to spend the setup interview getting their use case red lines right, because those red lines "drive everything." The setup interview is run with `/ai-governance-legal:cold-start-interview`.